A warehouse operations agent checks stock and books pickups through tools, driven by the beta tool runner in Anthropic's SDK. Its developer named backup models for declined requests, then noticed in the logs that one of them was passed over on some turns.

Message threads can explain it. Server-side fallback, the Claude Messages API beta that retries a refused request on another model in the same call, ordinarily runs the models listed in `fallbacks` in order until one answers. On a message thread, the API might skip a fallback model. The developer never asked for a thread, but the SDK's beta tool runner uses one by default, so the agent falls under this behavior.

The agent's logging should read the outcome from the response instead of assuming the order. The `model` field names the model that answered, and `usage.iterations` has a `fallback_message` entry when a fallback model ran.